Chat messages on a live-streaming platform need to be screened as they scroll by, and the developer assumes that a quicker, cheaper Claude model means giving up room for long chat history.

It doesn't. Claude Fable 5.2, Claude Opus 5.6, Claude Sonnet 5.6, and Claude Haiku 5.5 all have a 1M-token context window and 128K max output. They differ in input/output price per million tokens and in comparative latency. Fable 5.2 costs $8/$40 and Opus 5.6 costs $4/$20, both rated moderate. Sonnet 5.6 costs $2/$10 and is rated fast. Haiku 5.5 starts from $0.10/$0.50 and is rated fastest.

For high-volume screening, Haiku 5.5 has the lowest price and latency rating of the four. The ratings are relative to the lineup, and actual latency depends on prompt length, output length, and thinking effort, so long histories still affect response time.